**Copying the next request into a size check**

Before each step, a telescope-scheduling agent for an astronomy club copies its outgoing request and asks how many tokens it contains. The check has returned a 400 error ever since the agent began sending only new messages. A weekend bulk rerun of saved sessions fails item by item.

Both problems come from the `thread` parameter of message threads (Claude API beta, header `message-threads-2026-08-12`), which neither feature supports:

- **Token counting** returns a 400 error for any request that includes `thread`. Build the count request from the full conversation, with `system` and `tools`, even though continue requests leave those two fields out.
- **Message Batches** ends a request item that includes `thread` with an `invalid_request_error`, which appears in the batch results. Write each item with its full conversation and no `thread`.